On his first week at a small firm, a paralegal is asked to open a file for a new deal, see what else is open, and later shelve a finished one. In the corporate-legal plugin of Anthropic's claude-for-legal repository, one command covers all of it. `/corporate-legal:matter-workspace` takes `<new | list | switch | close | none> [slug]`, where a slug is the matter's short name, and the skill has Claude dispatch on the first token of `$ARGUMENTS`:

```
/corporate-legal:matter-workspace new <slug>
/corporate-legal:matter-workspace list
/corporate-legal:matter-workspace switch <slug>
/corporate-legal:matter-workspace close <slug>
/corporate-legal:matter-workspace none
```

`new` creates a matter workspace, runs a short intake and writes `matter.md`. `list` shows the matters with their status and marks the active one. `switch` sets the active matter, and `close` archives one. `none` detaches from any active matter so that work continues at practice level only, using the firm-wide profile.